**First thing to check when an agent hands back a fraction of the job**

An hours-long coding assignment comes back from Claude Sonnet 5.6 heavily narrowed, half finished, or declined outright, and the most recent change was a token allowance for the loop. Suspect that allowance before other parameters. An amount that plainly cannot cover the request, such as 20,000 tokens for multihour agentic coding, can produce behavior that looks like a refusal. The first remedy is a larger `total` in `output_config.task_budget`, the beta task budget of the Claude Messages API, which is enabled by the `task-budgets-2026-03-13` header.